**The `handshake` message in the Zoom plugin's RTMS bot example**

The `handshake` message is a JSON object that the bot sends on the signaling WebSocket in the RTMS (Real-Time Media Streams) bot example of the Zoom plugin, part of anthropics/knowledge-work-plugins. It has three fields: `type`, set to `'handshake'`, plus `timestamp` and `signature`. The bot sends it as soon as the socket fires its `open` event.

```javascript
ws.send(JSON.stringify({
    type: 'handshake',
    timestamp,
    signature
}));
```